# Briefing: The `/review-contract` Command in the Legal Productivity Plugin

**Purpose.** In Anthropic's Legal Productivity Plugin, `/review-contract` compares a contract with the organization's negotiation playbook, which is the team's configured set of standard positions.

```
/review-contract
```

**Input.** A contract can arrive as an uploaded file, as a URL or as pasted text. The command also requests three pieces of context from the user: the side they represent, the deadline and the areas to focus on.

**Method and output.** The review proceeds clause by clause against the configured playbook. It produces flagged deviations from the playbook, redlines (marked-up edits to the contract's wording) and an analysis of business impact.

**Audience.** The plugin as a whole targets four personas. Commercial Counsel handle contract negotiation, vendor management and deal support. Product Counsel deal with product reviews, terms of service, privacy policies and IP (intellectual property) matters. The Privacy / Compliance persona covers data protection regulations, DPA (data processing agreement) reviews, data subject requests and regulatory monitoring. Litigation Support works on discovery holds, document review prep and case briefings.

**Connected systems.** The plugin works best when connected to a team's existing tools via MCP (Model Context Protocol). Its pre-configured servers include Microsoft 365, Atlassian, Egnyte, Box and Slack. A file named CONNECTORS.md, which comes with the plugin, gives the full list of supported categories and options.